**Briefing: prompt evaluation arrives in the Anthropic Console (July 9, 2024)**

On July 9, 2024, Anthropic announced that users of the Anthropic Console, its developer console, could generate, test and evaluate prompts in one place. The release added new features, among them automatic test case generation and side-by-side comparison of outputs.

**Reasoning behind the release.** Anthropic argued that the quality of a prompt has a significant effect on the results an AI-powered application delivers. It also said that good prompts are hard to write, because the author needs both deep knowledge of what the application requires and expertise with large language models. The company described its aim as streamlining this process so that development goes faster and outcomes improve.

**Where a prompt starts.** The Console includes a built-in prompt generator, which the announcement said was powered by Claude 3.5 Sonnet. A user describes a task in ordinary words, and Claude writes a high-quality prompt for it. The sample task Anthropic gave was "Triage inbound customer support requests."

**What was new.** Test case generation has Claude produce inputs on which to try a prompt. Output comparison places the results of different prompts next to each other.

**Availability.** According to the July 2024 announcement, both test case generation and output comparison were available to all users on the Anthropic Console.